**Keep-tail and background compaction: which turns fail**

Keep-tail compaction summarizes older turns and resends the newest ones verbatim; background compaction prepares a summary off the critical path and swaps it in later. On Claude models with preserved thinking, such as Claude Fable 5.1, both replay thinking that no longer matches its history. Keep-tail fails on the kept turns, whose thinking was produced with the full history present. Background compaction fails on every turn produced above the swap point. Without the `compact-2026-09-04` beta, neither has an append-only client-side form.